# Questions about `rm` on removable drives in Claude Code on Linux

**I typed no absolute path. Why did Claude Code show the mounted drive prompt?**

The mounted drive prompt, whose reason is `Dangerous rm operation on mounted drive path: <path>`, is based on where the target lands, and relative targets are resolved from your working directory. Running `rm -rf build` from `/run/media/alex/USB` targets `/run/media/alex/USB/build`. On macOS, the same command from `/Volumes/USB` targets `/Volumes/USB/build` and is prompted as well.

**Which paths under `/media` and `/run/media` are covered?**

A recursive `rm` or a `/*` removal gets the prompt for these shapes, where each placeholder is a single path segment:

- `/media/<user>`
- `/media/<user>/<drive>`
- `/media/<user>/<drive>/<name>`
- `/run/media`
- `/run/media/<user>`
- `/run/media/<user>/<drive>`
- `/run/media/<user>/<drive>/<name>`

**What if a command computes the folder to delete?**

Suppose a file holds the path, and the removal is written this way:

```bash
rm -rf "$(cat old-build-path.txt)"
```

The target of this recursive `rm` is nothing but command substitution output, so Claude Code can't check it in advance. It counts the target as a critical path, its term for directories like the root and your home directory that it protects from `rm` and `rmdir`. Run the substitution by itself first:

```bash
cat old-build-path.txt
```

Then remove the literal path that it printed, which is also what the prompt tells Claude to do. The literal command is checked too: if the printed path is `/media/alex/USB/build`, a recursive `rm` on it matches `/media/<user>/<drive>/<name>` and gets the mounted drive prompt.